"Learn to work agentically" is a section of AI Fluency for Scientists (beta) on Claude Academy. It notes that in a chat the user directs every step, so the AI saves time only while the user is there. It teaches how to hand over a whole workflow and how to know whether the result can be trusted. Learners end with a tested skill that does part of their work the way they would, and an agent that reports on their field every week.